**Handling `text` and `redacted` advisor blocks**

`text` and `redacted` are the two kinds of content block that advisor events can carry in Claude Managed Agents (beta header `managed-agents-2026-04-01`). A `text` block holds the advice that a stronger advisor model gave the agent. A `{"type": "redacted"}` block is a placeholder for advice that Anthropic's policy withholds. Code that consumes these events should treat both kinds as equally normal, because the policy can change without any change to the API. One suitable response to a redacted block is to print a marker such as:

```
[redacted advice: content withheld by the advisor model's policy]
```